The Code Modernization plugin's early-access live progress pane only watches. It does not block or rewrite any edit or command. The legacy source is kept read-only by the workspace's own permission rules, in which this rule is denied:

```
Edit(/legacy/**)
```

The plugin README covers that setup under "Set it up so it runs smoothly".